**I assumed a vault credential gets linked to an MCP server by the server's name, like "github". Is that how it works?**

No, the link is the URL. Claude Managed Agents (beta) looks through the session's vault, a registered collection of credentials, for one whose `mcp_server_url` points to the same server as the `url` in the agent's `mcp_servers` entry. For a Model Context Protocol (MCP) server declared at `https://api.githubcopilot.com/mcp/`, the credential's `mcp_server_url` has to refer to that server. Credential types include `static_bearer` and `mcp_oauth`.

The server's `name` has another job: it ties the server to its `mcp_toolset` entry through `mcp_server_name`.

When no credential in the vault matches the URL, the platform still tries to connect, but it does so without authentication.